Sam has a calendar reminder that says "write the handoff" every Monday morning, when his team's on-call rotation changes. He dismisses it about half the time, and the incoming engineer gets nothing.

A scheduled task in Claude Cowork replaces the reminder. Sam either types `/schedule` in the prompt or opens Scheduled in the Cowork sidebar. Using the `/standup` skill from the Engineering plugin, customized for his team, he enters:

```
/schedule Every Monday at 9am, run /standup over the prior 7 days of pages, #support-escalations, and prod deploys, write the handoff to Platform/Oncall/<week>.md, and post it to #oncall.
```

The skill then writes the brief at the end of every rotation, whether Sam remembered or not.